**Briefing: The Square plugin for Claude**

Square has a plugin in the Claude marketplace, published at claude.com/marketplace/plugins/square. The listing sums up its purpose in one line: "Search and manage transaction, merchant, and payment data." An "Add to Claude" link on that page is how a user adds it.

*What it reaches.* The listing says the plugin gives access to Square's commerce platform and names five activities on that platform:

- viewing transaction data
- managing customer profiles
- tracking inventory
- processing payments
- analyzing sales patterns

Some of these verbs describe looking at information, as with viewing transactions or analyzing sales patterns. Others describe acting, as with managing customer profiles or processing payments. The one-line summary carries the same pairing in its words "search and manage."

*How the work is done.* Square's marketplace entry also describes three broader jobs: handling point-of-sale operations, generating financial reports, and managing business operations. It says these are carried out through Claude's natural language interface, meaning that the user states a request in ordinary words. The goal given in the listing is "streamlined commerce management."

*Summary for a reader deciding whether to look further.* By its own listing's account, the Square plugin covers transaction, merchant, and payment data, extends to customers, inventory, and sales analysis, and brings point-of-sale work and financial reporting into a conversation with Claude.